# Lecture notes: matching Claude model families to web search features

**1. Accepting the tool.** Twenty model IDs support the web search tool, which gives Claude real-time web content with cited sources. Grouped by family:

- **Opus:** `claude-opus-5-6`, `claude-opus-5-5`, `claude-opus-5`, `claude-opus-4-8`, `claude-opus-4-7`, `claude-opus-4-6`, `claude-opus-4-5-20251101`
- **Sonnet:** `claude-sonnet-5-6`, `claude-sonnet-5-5`, `claude-sonnet-5`, `claude-sonnet-4-6`
- **Haiku:** `claude-haiku-5-5`, `claude-haiku-4-5-20251001`
- **Fable:** `claude-fable-5-2`, `claude-fable-5-1`, `claude-fable-5`
- **Mythos:** `claude-mythos-5-2`, `claude-mythos-5-1`, `claude-mythos-5`, `claude-mythos-preview`

A program need not hard-code this list, because the Models API exposes the answer for each model as `capabilities.server_tools.web_search.supported`.

**2. Supporting dynamic filtering is a narrower condition.** Basic search loads every result into the context window. Dynamic filtering has Claude write and run code that discards irrelevant content first, which saves tokens on requests with many searches. It calls for tool version `web_search_20260209` or later, and for a Claude 4.6 or later model or Claude Mythos Preview. The two 4.5 entries, `claude-opus-4-5-20251101` and `claude-haiku-4-5-20251001`, accept web search but fall outside that range.

**3. One model has its own platform list.** Web search with Claude Mythos Preview works on the Claude API, on Microsoft Foundry and on Claude Models on Google Cloud (Google managed). The last of these provides only `web_search_20250305`, the basic version without dynamic filtering.

**4. Order of checks.** Ask first whether the model accepts web search, then whether it qualifies for filtering, and finally whether the chosen platform offers that version of the tool.